A private equity associate gets a short deal summary from a banker on Monday morning and wants a first-pass read before the team meeting. She already uses Anthropic's Claude for Financial Services plugins and wonders whether one of them covers that step.

The private-equity vertical plugin in the anthropics/financial-services GitHub repository has a slash command for it, `screen-deal`. Its description reads "Screen an inbound deal (CIM or teaser)". A CIM or a teaser is the deal document that the command works from. The definition lives at:

```
plugins/vertical-plugins/private-equity/commands/screen-deal.md
```

Vertical plugins in this repository bundle skills, slash commands and data connectors by financial-services vertical, and they can be installed on their own. The repository's README says its agents draft analyst work product for review by a qualified professional and do not make investment recommendations, so the associate is still responsible for verifying the result.